**Briefing: Sherif Mansour of Atlassian on context and on Claude**

*Speaker.* Sherif Mansour is Head of AI at Atlassian, the maker of Jira and Confluence. His remarks below appear in Anthropic's customer case study on how Atlassian builds AI agents with Claude and Google Cloud.

*His argument about differentiation.* Mansour started from two assumptions: that every customer, Atlassian included, gains access to more intelligence each year, and that the cost falls at the same time. He asked, "If you assume that every customer, including ourselves, has access to more and more intelligence every year, and the cost also drops at the same time, then what is the most sustainable differentiation any company can have?" His answer was, "It's just the context." He acknowledged that the word sounds abstract and defined it as "really just the knowledge they have everywhere."

*The product tied to that argument.* The case study treats context as a more durable problem than customers' workflows, and it identifies Teamwork Graph as the system built to solve it. Teamwork Graph is Atlassian's connected map of the billions of objects spread across a customer's apps.

*His assessment of the models.* Atlassian uses Claude for its most complex and long-running AI work. Mansour said, "The Claude models are better at following complex instructions consistently, especially where quality and trust matter a lot." This is his own judgment, and he spoke of the Claude models as a group without naming a particular version.